While reading traffic on the LLM gateway she operates for a manufacturing firm, Amara notices requests from Claude Desktop that mention a user name and folder paths, although nobody typed them into a prompt.

These can come from Auto mode checks. In Claude Desktop's **Auto mode**, a safety check reviews Claude's actions and blocks those it judges risky. For Claude Desktop on third-party (3P) with an LLM gateway, sessions by default ask the model provider behind the gateway to perform that review.

Every request that asks for the review describes the session, with details such as folder paths and a user name, and both the gateway and the provider receive that description. The requests can be stopped by turning off server-side Auto mode checks, which Amara can take up with whoever manages Claude Desktop.